When a customer inquiry gives a required delivery of 3 November on page 1 and "week of 10 November" on page 2, the record should show both dates, where each appeared, and the stakes, namely that a week decides whether current shop load can absorb the job. All values found, their sources and the reason the difference matters are logged together with the line and the field. Those four items make up an entry in the ambiguous register of the customer-inquiry-intake skill, part of Anthropic's Claude for Manufacturing plugin.